**Is the heartbeat in MCP Events just a keepalive ping?**

It is more than that. In the MCP Events extension (SEP-3415, created 2026-10-05, status Final), the heartbeat on a push stream does two jobs. One is liveness, which lets the client notice a disconnect. The other is cursor advancement: the heartbeat carries the cursor, the client's opaque resume position, so it stays current when no events arrive. Only cursor advancement is specific to this extension, and the SEP notes that liveness may move to the core MCP protocol. Because the SEP is a historical record of the accepted design, consult the current MCP specification for any later change.